**`response.stop_reason == "pause_turn"` in Python**

This check, written with the Anthropic Python SDK, detects a web search turn that hit the server-side iteration limit. The second call repeats `tools` and ends `messages` with the paused content. The code applies to requests without Resumable Messages (beta), and it sends no container ID.

```python
client = anthropic.Anthropic()
tools = [{"type": "web_search_20250305", "name": "web_search"}]
question = {"role": "user", "content": "Search for recent battery research"}

response = client.messages.create(
    model="claude-opus-5-6", max_tokens=4096, tools=tools, messages=[question]
)

if response.stop_reason == "pause_turn":
    continuation = client.messages.create(
        model="claude-opus-5-6",
        max_tokens=4096,
        tools=tools,
        messages=[question, {"role": "assistant", "content": response.content}],
    )
```